A startup's finance manager opens the monthly bill and finds a spike. A test script had been left looping over a weekend, sending request after request to Claude in Amazon Bedrock. He wants to know whether the company can get that money back and whom to ask.

Usage of Claude through Amazon Bedrock is non-refundable, so the charges from the runaway script are not something he can simply reclaim. One group of customers has a further contact: those with a private offer and a direct contract with Anthropic for their Bedrock usage can reach out to their Anthropic relationship manager for additional assistance. That is an offer of assistance, not a promised refund. The finance manager checks whether the startup has such a private offer and direct contract; if it does, he writes to the Anthropic relationship manager.